**Staying at the old effort level after leaving Claude Sonnet 4.6, 5 or 5.5**

To keep requests running at the level they ran at before, write `high` into each Messages API call as the effort level when adopting Claude Sonnet 5.6. Leaving effort out was enough on Claude Sonnet 4.6, Claude Sonnet 5 and Claude Sonnet 5.5, where an unset level meant `high`. On the newer model the same omission raises no error and produces a lower level. Teams that aren't committed to `high` can compare several levels first. The setting that changed is the default effort, which is now `medium`.